Claude Managed Agents provides multiagent orchestration, which is how the orchestrator strategy gets built. The developer configures an orchestrator agent along with the subagents that it is able to call, and every one of those agents has its own model setting. That separation lets a frontier model handle planning, dispatch and synthesis while lower-cost models carry the bulk work, for example Claude Opus 5.5 coordinating Claude Sonnet 5.5 subagents.